**When a connected tool is unavailable to the legal plugin**

Noting gaps and suggesting manual checks is what Anthropic's Legal Productivity Plugin does when one of its tools cannot be reached, according to the README, which describes this behavior by saying the plugin "gracefully degrades when tools are unavailable". The tools in question are linked through Model Context Protocol (MCP) servers, and a team sets up those links in the plugin's `.mcp.json` file.